Anthropic's `mcp-server-dev` plugin, from the `anthropics/claude-plugins-official` repository, contains three skills: `build-mcp-server`, `build-mcp-app` and `build-mcpb`. They compose into a full build path for an MCP server. The first is the entry point, the second adds interactive widgets shown in chat, and the third packages a local server together with its runtime.